Tomás is building a Windows kiosk that lets museum visitors talk to a remote guide. His program joins a video session without any error, yet none of his event-handling functions ever run. Nothing tells him that the session started or that the guide arrived.

According to the video-sdk/windows skill in the partner-built Zoom plugin for Claude, a Windows message loop is mandatory with the Zoom Video SDK for Windows. The SDK uses the Windows message pump to deliver callbacks, the functions it calls when events happen. Without a running loop, callbacks are queued but never fire. The skill says 99% of "callbacks not firing" issues come from a missing Windows message loop and labels this the most common issue. Tomás needs to add a message loop to his kiosk program, following the skill's guide at `troubleshooting/windows-message-loop.md`.